**`/bug` confirmation in Claude Code**

`/bug`, the Claude Code command that sends a report, was changed in version 2.1.328 on November 19, 2026, to ask Yes or No before sending. As a result, pressing Enter repeatedly no longer sent a report and no longer opened GitHub.